# How to get alerted when a fixed fleet of Claude Code runners shrinks

In a Claude Code self-hosted environment (public beta, Team and Enterprise plans), runners execute cloud sessions on your hosts. The Prometheus alert for lost runners in a fixed fleet is `ClaudeRunnersBelowFloor`, an extra rule that you load beside the sample alert rules. Fleets of on-demand runners load `ClaudeOrchestratorSessionsWaiting`, `ClaudeOrchestratorQueueWaitHigh`, and `ClaudeOrchestratorAbsent` instead.

**1. Confirm that the fleet is fixed.** With on-demand runners the count follows demand, so this rule would fire every time demand is low.

**2. Load the rule.** It has critical severity and fires once fewer registered, scraped runners than the floor have remained for 10 minutes.

```yaml
groups:
  - name: claude-code-self-hosted-fixed-fleet-capacity
    rules:
      - alert: ClaudeRunnersBelowFloor
        expr: (count(claude_code_self_hosted_runner_info{namespace="claude-runners"}) or vector(0)) < 2
        for: 10m
        labels: {severity: critical, namespace: claude-runners}
```

**3. Set the floor.** The `2` in `expr` is the floor. Change it to about half your replica count, rounded up. A three-replica fleet keeps `2`, which makes the alert fire when one runner or none is left.

**4. Set the namespace.** Replace `claude-runners` in two places: the matcher inside `expr` and the entry under `labels`. Copy the whole alert for each further namespace. If your scrape targets have no `namespace` label, delete both the matcher and the label. Otherwise the alert reads 0 and fires.

**5. Record the response order.** When the alert fires, check the runner workloads first. If all of them are running, check the scrape targets next.